**Overriding the config of a single computer tool**

Config overrides for Claude's computer tools in the beta Messages API are defined tool by tool, with a separate object type for individual tools. Overrides for waiting (`wait`) go in `BetaComputerWaitConfig`, those for typing text (`type`) in `BetaComputerTypeConfig`, those for capturing a region (`zoom`) in `BetaComputerZoomConfig`, and those for triple-clicking (`triple_click`) in `BetaComputerTripleClickConfig`.

```
wait          BetaComputerWaitConfig
type          BetaComputerTypeConfig
zoom          BetaComputerZoomConfig
triple_click  BetaComputerTripleClickConfig
```